**Q: I thought findings about how people use Anthropic's AI stay inside the company. Do they ever get published, and could someone spot my usage in them?**

They can leave the company. Anthropic may share insights on how its AI systems are being used with external audiences or with the public, in order to advance its mission. What it shares is aggregate and privacy-preserving. Clio, the Anthropic system for this kind of analysis, implements aggregation thresholds, which require every insight to represent a meaningful diversity of users and inputs. That requirement is what guards against someone identifying an individual's specific usage patterns in a shared result, since each insight has to reflect varied users and varied inputs.